"We clicked Link profile yesterday, so why has nothing changed?" A customer sends this ticket to the developer of a Claude-based legal research tool, who had assumed the click unlocked extra access.

Linking in Anthropic's Verification Portal grants no approval. A user profile is the record whose ID a platform sends on every Claude API request made for one end customer. Linking connects that profile to the customer's own Anthropic organization. After that, programs the organization is approved for apply to requests carrying the profile's ID. Cyber Verification Program access levels differ, because the customer turns those on for each linked profile.

The developer has two things to confirm. The customer's organization needs approval for the program, which it applies for in the portal. The tool's requests for that customer also need to carry the linked user profile's ID.